**What is the Lumnia plugin for Claude, in short?**

Lumnia is a plugin listed in the Claude marketplace for people who need to engage outside law firms. Its listing names three things that can be done inside Claude: drafting a legal request, putting together a shortlist of law firms, and comparing the proposals that firms send. It also covers sending invitations to firms, through Lumnia or a connected mail tool with the user's approval. Confirming the engagement with a firm is done in Lumnia.